Grace builds tools for a bookkeeping firm. Clients upload a batch of receipts, an agent pulls out the figures, and the job is over. She currently keeps a server running around the clock for work that has a clear beginning and end.

The ephemeral session pattern for hosting the Claude Agent SDK suits her case. It creates a container for each user task and destroys that container when the task completes. The pattern is best for one-off tasks: invoice and receipt extraction like hers, bug investigation and fix, document translation, and media transformation.

Her clients are not locked out in the meantime, because a user may still interact with the AI while the task is running. After completion the container is destroyed, so Grace must store the extracted figures somewhere other than the container's own filesystem.